`.run()` starts `EnvironmentWorker`, the SDK worker for self-hosted sandboxes in Claude Managed Agents (beta). In Python the class comes from `anthropic.lib.environments`, and the call is awaited. Here `client` is an `AsyncAnthropic` client built with the environment key, and `get_order_status` is a custom tool that your code implements:

```python
from anthropic.lib.environments import EnvironmentWorker

environment_id = os.environ["ANTHROPIC_ENVIRONMENT_ID"]
await EnvironmentWorker(
    client,
    environment_id=environment_id,
    environment_key=environment_key,
    workdir="/workspace",
    tools=lambda env: [*beta_agent_toolset_20260401(env), get_order_status],
).run()
```

The directory given as `workdir` has to exist before the worker starts.